**Claude Code: "This account is on hold" and the Claude Design variants**

`This account is on hold and can't sign in` is a Claude Code message that comes with a link, and the step to take is to open that link to view details or appeal. Two related messages name Claude Design: `This Claude Design account is on hold` and `The account signed in to Claude Design is on hold`. The same step applies to them, so all three are handled through the link that the message contains.